The `checkout` and `post-session` lifecycle hooks of a Claude Code self-hosted runner can make git commits of their own. When the runner is on v2.1.280 or later and was started with `--configure-git`, those commits are signed as the session, just as commits made inside the session are. They differ in one respect: they don't get the `Co-authored-by:` trailer for the session's creator. Self-hosted environments, where these runners operate, are in public beta on Team and Enterprise plans.